Taped beside a developer's monitor is a handwritten chart of which Claude model accepts which options, kept for an insect photo logging app that sends pictures and expects typed results. He plans to turn the chart into `if` statements. Claude for Foundation Models (Swift, beta, OS 27 betas) already tracks this.

Every `ClaudeModel` value declares its capabilities in five areas: sampling parameters, effort levels, adaptive thinking, structured output and image input. The package consults them to choose which request fields to send, because a field that a model rejects is a hard error. Compiled-in constants carry the correct capabilities, so this line needs nothing more:

```swift
ClaudeLanguageModel(name: .opus5_5, auth: auth)
```

Hand declaration comes up only for an ID that isn't compiled in. There he would use `ClaudeModel(id:capabilities:)` and spell out what that model accepts, since the package won't guess.